Suggesting "Tuesday 2–2:30 PM" to an owner who already has a client call in that slot erodes trust immediately. Avoiding this takes a Calendar check first: pull the next two business days, offer only windows clear of existing events by a ±15-minute buffer, and, when nothing is free, state that and offer to search further ahead. These steps are what the lead-triage skill in Anthropic's Small Business plugin asks of Claude.